With Lacuna Research added, Claude can map a research area in machine learning and AI. The connector's Claude marketplace listing breaks such a map into three parts: the main lines of work, the leading authors and generated research hypotheses. The listing uses the word "generated" for the hypotheses. Lacuna, the knowledge graph behind the connector, covers 28,000 research directions according to the same listing.